**Budgeting for an agent that sends only new messages**

Estimating costs for a long agent loop doesn't call for new numbers when the server holds the conversation: prices and rate limits on the Claude API are identical with and without it. Certain failures use no tokens either, because the rejection comes ahead of any model run and leaves the stored conversation and its expiry time untouched. This holds for message threads (beta) and their five error codes, which include `thread_not_found` and `thread_already_continued`.